**One assistant message, two authors**

Imagine `claude-opus-5` produces half of a lengthy report and then declines to go on. A second model might be able to carry the turn forward, leaving a single `assistant` message that contains blocks from both. The client gets there by resending every completed block of the turn, the refused response's included, at the end of `messages`. A `fallback` block leads the reply, and the reply's `content` is appended to that existing message. This is the takeover option of Resumable Messages (Claude API, beta header `resumption-2026-10-08`).